**Q: Do I have to write the loop that catches each tool request from Claude, forwards it to my MCP session, and sends results back?**

No, the Anthropic Python SDK's tool runner handles tool execution automatically. Convert each Model Context Protocol (MCP) tool with `async_mcp_tool` and hand the list to the beta method `client.beta.messages.tool_runner()`. Below, `mcp_client` is an initialized `ClientSession`, and the awaited lines run inside an async function:

```python
from anthropic.lib.tools.mcp import async_mcp_tool

client = AsyncAnthropic()

tools_result = await mcp_client.list_tools()
runner = client.beta.messages.tool_runner(
    model="claude-opus-5-6",
    max_tokens=1024,
    messages=[{"role": "user", "content": "Which tools can you call?"}],
    tools=[async_mcp_tool(tool, mcp_client) for tool in tools_result.tools],
)
final_message = await runner.until_done()
```

Awaiting `runner.until_done()` gives you the final message. The helper ships in the `anthropic[mcp]` extra, which needs Python 3.10 or later.